`/v1/agents/{agent_id}` is the path that addresses one agent in the beta Agents API, part of Anthropic's Claude API reference. A `GET` on it is the Get Agent operation, and a `POST` on it is the Update Agent operation. Adding `/archive` to the path and sending `POST` performs Archive Agent.

```
GET  /v1/agents/{agent_id}           # Get Agent
POST /v1/agents/{agent_id}           # Update Agent
POST /v1/agents/{agent_id}/archive   # Archive Agent
```